An irrigation-scheduling agent in Python lets the SDK loop through weather lookups and valve commands. Its developer never asked the server to hold the conversation, yet later requests contain only the newest messages. The developer wants to know why and how to switch it off.

The SDK's beta tool runner uses a message thread by default. Message threads are a beta Messages API feature (header `message-threads-2026-08-12`) that stores the conversation briefly so each turn uploads only what is new. The default can be turned off when the runner is created. In Python:

```python
tool_runner(..., thread=False)
```

TypeScript uses `toolRunner({ ..., thread: false })`, and Go uses `BetaToolRunnerParams{DisableThread: true}`.

A runner that creates its own thread uses the `continue_unthreaded` setting by default. It carries on without `thread` after a `thread_unsupported_request` error, or when the first continue request after a replay returns `thread_not_found` again.